Prompt caching saves two separate things on the Claude API, money and time, and one doesn't predict the other. With a short prompt, the cost saving may be large while the seconds gained are too few to show up in a measurement. The latency case for caching is a long prompt that gets read again on every call. There it is the first step, followed by work on input tokens: trimming what the task doesn't use, or deferring it.